An auction house runs an agent that checks past sale prices for about twenty lots per session. Its developer wants each price lookup removed from the conversation once the lot is done, expecting a smaller bill.

Context editing on the Claude API clears stale tool results, so it matches the goal, but frequent clearing is the expensive way to use it. Each clear costs a cache write, because the changed part of the cached prompt is written again instead of read. Clearing should happen in a few large batches.

The saving may not appear at all. In Anthropic's issue-triage test, on an earlier model without preserved thinking, context editing added 73% to the cost of the short 20-issue run and changed nothing on the long run. The developer should compare total session cost with and without it before keeping it.